Dr. Eliezer Katz, Chief Medical Officer of Eledon Pharmaceuticals, is quoted in Anthropic's case study on Bluenote, a builder of Claude-powered life sciences agents. Drawing on 20+ years as a transplant surgeon, he said he was excited to see reliable and intelligent AI agents redefine drug development timelines. In his words, "Across critical functions like Clinical Operations, CMC, and Safety, we can streamline operational complexity—all while preserving the quality standards that ensure patient safety."